`builtinBrowserSignInCodesEnabled`, a boolean in Claude Desktop on 3P (third-party deployments) since 20.10192.0, lets Claude find a one-time sign-in code in a user's connected apps, such as email, and offer it for the user's approval. It applies in the built-in browser and in Claude in Chrome. Claude offers no code at sites the app knows as banks or payment sites, nor at the sign-in services of Google, Apple, Microsoft, Okta, Auth0 and GitHub. Typing a code by hand is always possible. Any code Claude finds remains in the chat and in any logs holding that chat.